Naming a variable `canceled` does not mean its status prints as that word. After Java code cancels a Claude Message Batch, which is a set of asynchronously processed Messages API requests, the Claude Java SDK returns a `MessageBatch` whose processing status describes a cancellation under way. Running `System.out.println(canceled.processingStatus());` on the result of `client.messages().batches().cancel(batch.id())` prints `canceling`.

```java
System.out.println(
    client.messages().batches().cancel(batch.id()).processingStatus()); // canceling
```